# Glossary of Claude Tag network controls

These terms come up when managing Bundles with the Claude Tag API, a beta for Claude Enterprise organizations. Unless noted, the definitions assume an environment that Anthropic hosts.

**Domain entry.** An allow or block rule in a Bundle. It affects only requests that go through Agent Proxy.

**Agent Proxy.** The component that compares requests with domain entries and Bundle credentials, level by level.

**Channel level.** The first level checked. It includes Bundles attached directly to a Slack channel and Bundles that a claude.ai rule applies in many channels.

**Slack defaults.** The third level, covering every workspace. Channel and workspace Bundles precede it, and organization-wide Bundles follow it.

**Network access setting.** A setting of the environment. It governs pages that Claude opens with its fetch tool, plain HTTP requests and some package installs, none of which domain entries allow or block. A block entry alone doesn't keep the fetch tool or plain HTTP from a host; the environment must also disallow that host.

**Repositories that Claude can use.** The control for API requests and Git operations on GitHub. A domain entry has no say over those requests.

**Web search.** A capability with no network control at all, because it runs on Anthropic's servers. Neither domain entries nor environment settings apply to it.

**Self-hosted environment.** An environment that you host yourself. Domain entries take effect there only if its sessions send their requests through an Agent Proxy.

**Self-hosted Agent Proxy.** An Agent Proxy that you run.